**Is External Storage in the PHP SDK generally available? Also, can I get notified when it breaks?**

When External Storage arrived in version 1.13.0 of the Anthropic PHP SDK (anthropic-sdk-php) on 2026-11-23, it was added to the Admin API beta, so that release offered it as a beta feature. For notifications, the same version added webhook events for external storage failure and for recovery, which cover both the moment storage fails and the moment it comes back. Version 1.13.0 had one further, unrelated change: an additional error code on Message Batches creation.